A model judge rates each suggestion from a Claude-powered wine pairing app, and its written reasons go into a notes file matched to cases by hand. The developer considered squeezing the text into the score field instead.

Rows of `results.jsonl` in the `/claude-api build-eval` layout already have a place for that text. `grade` holds the score as a bool, a number or a `{metric_id: number}` dict. Judge rubric text goes in `explanation`, an optional sibling field shaped as `{metric_id: str}`:

```json
{
  "grade": {"pairing": 0.0, "budget": 1.0},
  "explanation": {"pairing": "Suggested a heavy red for oysters.", "budget": "Within the stated price."}
}
```

Here two metrics are tracked, so `grade` has to be the dict form. Both ids must also be declared under `metrics` in `.claude/hillclimb/<flow>/_state.json`.